A 403 or 404 returned by `ant apply` in the copilot-kit-ag-ui finance assistant quickstart, part of anthropics/claude-quickstarts, has two possible meanings. One is that the org does not have access to the Managed Agents beta. The other is that the model, `claude-fable-5` in this quickstart, is unavailable under the org's data retention policy.